`REVIEW.md`, the file of review-only instructions for Claude Code's Code Review, is read from one of two places: the pull request's base branch or the repository's default branch. Code Review never takes it from the pull request's own changes. Editing `REVIEW.md` inside a pull request therefore has no effect on how that pull request is reviewed, and the edit has to be merged before review behavior changes.